**Getting components loaded by placing them correctly**

A Claude Code plugin can have its parts loaded just by putting them where Claude Code looks. Markdown files in `commands/` and `agents/` are picked up, as is any subdirectory of `skills/` that holds a `SKILL.md`. Hook configuration comes from `hooks/hooks.json` and MCP server configuration from `.mcp.json`, with the manifest as an alternative for both. That manifest, `.claude-plugin/plugin.json`, is read on enabling the plugin, and any custom paths in it add to the defaults, which still load. The plugin-structure skill in Anthropic's plugin-dev plugin calls this the auto-discovery mechanism.